Priya manages a small design team and spends most of her day in Claude Code. She keeps switching windows to look up what colleagues said in the company chat and to post replies, and she wants her coding agent to do that for her.

The Slack plugin in Anthropic's knowledge-work-plugins GitHub repository addresses this. It lives under `partner-built/slack` and integrates Slack with Claude Code, supplying tools to search, read, and send messages in Slack. Priya needs the Claude Code CLI installed and a Slack workspace whose admin has approved MCP integration. She can then install the plugin by cloning it locally:

```bash
git clone https://github.com/slackapi/slack-mcp-plugin.git
cd slack-mcp-plugin
claude --plugin-dir ./
```

The Slack MCP server is configured automatically when the plugin loads, and she is prompted to authenticate into her workspace via OAuth.